**We plan to attach a throwaway Cloud KMS key to our Claude Platform workspace for testing, then swap in the real one. Any problem?**

Yes, that swap isn't possible. Attaching a customer-managed encryption key (CMEK) to a Claude Platform workspace is permanent. Once it's attached, you can neither detach it from the workspace nor put a different key in its place.

Treating the key as disposable carries a second danger. If someone deletes it in Google Cloud KMS, Anthropic has no way to recover the data that it protects.

So attach only the key that you intend to keep for that workspace. Before you attach it, you can check the connection by clicking **Verify** next to the key in the Claude Console's **Encryption keys** list.